**Stopping Claude Code from reacting to "ultrathink"**

By default, a prompt containing the word `ultrathink` makes Claude Code add an in-context instruction asking for deeper reasoning on that turn. To turn that keyword handling off, instruction included, run Claude Code v2.1.316 or later and give the variable `CLAUDE_CODE_DISABLE_ULTRATHINK` the value `1`. Either a settings file or the shell can hold it:

```bash
CLAUDE_CODE_DISABLE_ULTRATHINK=1 claude
```